A language-tutoring app resends the same long lesson guide on every student turn. Its developer is building a budget spreadsheet for Claude Sonnet 5.5 and wants to know what storing and reusing that guide costs.

Prompt caching covers this: a repeated prefix is written to the cache, then read back at a lower price. Claude Sonnet 5.5 list prices per million tokens are:

- $2 USD for input
- $2.50 USD for a 5-minute cache write
- $4 USD for a 1-hour cache write
- $0.10 USD for a cache read
- $10 USD for output

The spreadsheet needs a row for each of the five, filled from the token counts in each response's `usage` fields. Figures from Claude Sonnet 5 shouldn't be copied over: its cache-read price in Anthropic's cache duration measurement was $0.20 USD per million tokens, twice the Claude Sonnet 5.5 price.